A teammate who is shown a plant's setup page in Claude for Manufacturing sees whether each rate is confirmed, set in environment or not set, but not the plant's numbers, because the setup file carries the `### Commercial rates` lines with every value removed. The values live in one of two places: an `MFG_*` variable, or the `## Plant rates` file with its private page. Repository files, files copied between customers and the setup file itself are off limits. The config profile calls this its storage rule.